# Memo to a new teammate: where our comment router can run

Welcome aboard. You asked why the comment router uses Claude's structured outputs and whether that choice ties us to one cloud.

The router reads a category for each incoming customer comment and picks a work queue from it. Since code acts on that category, the answer has to arrive in a known shape. Structured outputs give us that: we send a JSON schema along with each request, and Claude's response follows the schema.

As for clouds, the feature has stable status on seven platforms:

1. Claude API
2. Amazon Bedrock
3. Amazon Bedrock (bedrock-runtime)
4. Claude Platform on AWS
5. Claude Models on Google Cloud (Anthropic managed)
6. Claude Models on Google Cloud (Google managed)
7. Microsoft Foundry

Entries 2 through 4 are the three routes through Amazon Web Services. Entries 5 and 6 show that on Google Cloud the status is the same whether Anthropic or Google manages the offering. None of the seven is marked beta.

You will also see the word "qualified" attached to this feature's zero data retention (ZDR) eligibility. In practice it means that the comments we send as prompts are not stored, and the classifications Claude returns are not stored either. Only our JSON schema is cached, for as long as 24 hours after the last request that used it. Restrictions apply to Covered Models, so keep that exception in mind whenever you describe these terms to someone else.